**The `model-update` command in Anthropic's equity-research plugin**

Anthropic's GitHub repository anthropics/financial-services, titled "Claude for Financial Services", holds reference agents, skills, and data connectors for investment banking, equity research, private equity, and wealth management. Part of the repository consists of vertical plugins, which bundle skills, slash commands, and data connectors by financial-services vertical. One of these bundles covers equity research, and among its slash commands is `model-update`.

The command is defined in a short Markdown file at `plugins/vertical-plugins/equity-research/commands/model-update.md`. Its header carries two fields:

```
---
description: Update a financial model with new data
argument-hint: "[company ticker]"
---
```

The `description` field states the purpose of the command, and the `argument-hint` field shows that the expected argument is a company ticker, the short symbol under which a company's shares trade.

Below the header, the body gives Claude its instructions. The first one reads: "Load the `model-update` skill and plug in new earnings, guidance, or revised assumptions." The command and the skill share a name, and the command file itself contains no modelling steps. It points Claude to the skill and names three kinds of new data that can go into the financial model.

A second instruction covers the argument. When the user supplies a ticker, Claude is told to use it. When no ticker is given, Claude is told to ask the user two things: which model to update and what changed.

The repository's README states that nothing in it constitutes investment, legal, tax, or accounting advice, and that its agents draft analyst work product, such as models, for review by a qualified professional.